# Questions on reading a Managed Agents conversation from spans

The answers below concern the OpenTelemetry spans that the Claude API sends to a telemetry destination, an OTLP endpoint registered in the Console. This tracing is in beta and available on the Claude API only.

**Which setting puts message text on Claude Managed Agents turn spans?**
The destination's Content mode, which is either Metadata only or Full content. With Full content, each `anthropic.session.turn` span includes `gen_ai.input.messages` and `gen_ai.output.messages`, and the first turn of a thread adds `gen_ai.system_instructions`.

**Does the SDK's content setting carry over?**
No. The SDK's `traces.content_mode` is independent and has no effect on API spans, so choose both values on purpose.

**My backend has small field limits. What can I adjust?**
Lower the destination's optional Maximum content size. An empty value permits up to 8 MiB per span. The same form holds the Workspaces scope (All, selected, or all except) and the request headers for your backend's auth, whose values are write-only after you save.

**How do I put one agent's activity in order?**
Group by `gen_ai.conversation.id` and sort by start time. On the API's turn, model-request and tool spans, that attribute holds the ID of the thread, which is one agent's conversation inside a session. A single-agent session has one thread, while a multi-agent session has one for each subagent.

**Is that the `conversation_id` I set in my application?**
It is a different value. Yours tags SDK spans only, and the thread ID on API spans is separate from it.

**How do I tell tool types apart in the transcript?**
Read the span name. A prebuilt-toolset tool that the API ran in the session's environment (the container where tools execute) appears as `anthropic.tool_use <name>`. An MCP tool appears as `anthropic.mcp_tool_use <name>`, with its server named in `anthropic.mcp.server.name`.